# Design note: a documentation-checking subagent (Python Agent SDK)

**Context.** Our tool needs a subagent that compares documentation with code. We define it in Python with the `AgentDefinition` dataclass and register it by name in the `agents` dict of `ClaudeAgentOptions`.

```python
from claude_agent_sdk import AgentDefinition, ClaudeAgentOptions

options = ClaudeAgentOptions(
    agents={
        "docs-checker": AgentDefinition(
            description="Checks documentation against the code",
            prompt="Report statements in the docs that the code contradicts.",
            model="inherit",
            skills=["style-guide"],
            maxTurns=20,
            background=True,
            effort="high",
            permissionMode="dontAsk",
        ),
    },
)
```

**Required fields.** Only `description` (when to use the agent, in natural language) and `prompt` (its system prompt) must be supplied.

**Model.** We chose the alias `"inherit"`. Other aliases such as `"sonnet"`, `"opus"` and `"haiku"`, or a full model ID, are also valid overrides. With `model` omitted, Claude Code would select one in the subagent model order.

**Skills.** Our `style-guide` skill is preloaded into the agent's context at startup. Unlisted skills stay reachable through the Skill tool.

**Execution.** The agent stops after at most 20 agentic turns, and `background=True` runs it as a non-blocking background task when invoked. We left out `initialPrompt`, the text auto-submitted as the first user turn when the agent is the main thread agent, because this agent runs as a subagent.

**Effort and permissions.** `effort` is the reasoning effort, given as a named `EffortLevel` such as `"high"` or as an integer. `permissionMode` covers tool execution within the agent, subject to the subagent inheritance rules, which determine when it takes effect.

**Naming.** Fields are camelCase to match the wire format shared with the TypeScript SDK, unlike snake_case `ClaudeAgentOptions` fields such as `permission_mode`. Writing `max_turns=20` here would raise a `TypeError` at construction.